A finance controller at a game studio is building next quarter's cash forecast. He knows that the team's Claude activity costs money beyond the per-person fee, but he can't tell whether that money leaves the account before the work happens or after.

On a usage-based Claude Enterprise plan, the seat fee covers access only, and usage is billed separately at standard API rates. The timing depends on how the plan was purchased. With self-serve Enterprise, bought online, the organization pays for usage with credits that it purchases upfront. With sales-assisted Enterprise, set up through Anthropic's Sales team, usage is billed monthly in arrears, meaning after it has been consumed. The controller should forecast prepayments if the studio is self-serve, and a monthly bill for past usage if it is sales-assisted.